# Recipe: several tasks over one product manual, batched with caching

**Goal:** run different tasks against the same long manual through the Message Batches API, which processes Claude requests asynchronously, and make prompt cache hits as likely as possible.

**Ingredients:** the Python SDK, `MessageCreateParamsNonStreaming` from `anthropic.types.message_create_params`, and `Request` from `anthropic.types.messages.batch_create_params`.

```python
import anthropic
from anthropic.types.message_create_params import MessageCreateParamsNonStreaming
from anthropic.types.messages.batch_create_params import Request

client = anthropic.Anthropic()

shared_system = [
    {"type": "text", "text": "You write help-center material from product manuals.\n"},
    {
        "type": "text",
        "text": "<the entire product manual>",
        "cache_control": {"type": "ephemeral"},
    },
]

tasks = {
    "setup-steps": "List the setup steps.",
    "cleaning-tips": "Summarize the cleaning instructions.",
}

message_batch = client.messages.batches.create(
    requests=[
        Request(
            custom_id=task_id,
            params=MessageCreateParamsNonStreaming(
                model="claude-opus-5-6",
                max_tokens=1024,
                system=shared_system,
                messages=[{"role": "user", "content": task}],
            ),
        )
        for task_id, task in tasks.items()
    ]
)
```

**Why it is built this way.** The manual sits in a text block marked with `"cache_control": {"type": "ephemeral"}`. Defining `shared_system` once means that every Message request in the batch carries an identical `cache_control` block, the same instruction and the same document. Only `custom_id` and the user message vary. Identical blocks and as much shared cached content as possible are two of the recommended ways to raise the likelihood of cache hits.

**What you can gain.** The prompt caching discount and the Message Batches discount can stack, which lowers cost further than one feature alone. Cached content can potentially shorten processing time for the batch requests too.

**What to keep in mind.** The batch handles its requests asynchronously and concurrently, so hits are best-effort. Even this carefully shared structure makes hits more likely without making them certain.